A hotel software vendor is adding Claude Sonnet 5.5 in three places: a guest chat window, a coding agent for internal tickets, and a weekly occupancy analysis. The lead wants sensible first settings for how much work the model does in each.

Effort, set with `output_config.effort` in the Messages API, trades thoroughness against tokens. For Claude Sonnet 5.5, the starting point is `high` unless the workload is agentic or latency-sensitive, so the weekly analysis begins there. Agentic coding and multistep tool use begin at `medium` when tasks are well specified and go to `high` for harder or longer ones. Chat and other latency-sensitive work begin at `medium` or `low`, which covers the guest window. `xhigh` and `max` belong only where evals demonstrate better quality.

The coding agent's Python SDK request would include `output_config={"effort": "medium"}`.